**Counting a subagent's thinking tokens safely**

From TypeScript Agent SDK v0.3.228 (bundling Claude Code v2.1.228), a finished subagent's result can say how much of its output went to thinking. The number applies to the final API request only, not the full run. Both the containing object and the number may be missing or `null`:

```typescript
output_tokens_details?: {
  thinking_tokens?: number | null;
} | null;
```

Optional chaining with a fallback handles both cases, as in `usage.output_tokens_details?.thinking_tokens ?? 0`. On `AgentOutput`, the full path is `usage.output_tokens_details.thinking_tokens`.